**Q: Getting a 400 when I apply `anthropic_beta_spend_limit`. Which scopes can my org actually use?**

That depends on the kind of organization. The `scope` argument of this Anthropic Terraform resource says what the limit applies to, and only certain pairings are accepted. A Claude Enterprise organization sets `user` limits. A Claude Console organization sets `organization` and `workspace` limits. Every other combination, such as a Console organization asking for a `user` limit, returns 400, so check that pairing first. There is also an access condition: setting `organization` and `workspace` limits through the API is in an early access preview, and you request access by contacting your Anthropic account team.